**Q: Our runbook says reading effective settings through the Compliance API needs `read:compliance_org_settings`. I can't find that scope when creating a key, and our old key now returns 403. What happened?**

The runbook is out of date. The effective organization settings endpoint (`GET /v1/compliance/organizations/{org_uuid}/settings`) did require the separate `read:compliance_org_settings` scope before June 30, 2026. That scope has since been retired, so it can be neither selected nor granted at key creation.

If your old key holds only the retired scope, 403 Forbidden is the expected response. To restore access, create a new Compliance Access Key with `read:compliance_org_data` and use it for the call.